"Can we build the piece that plugs into the search and chat tools?" an operations manager asks Lindiwe, the internal tools engineer at her company. The tools in question are Rovo Search and Rovo Chat, and Lindiwe wants help from Claude with the build.

One of the jobs that the Atlassian Forge Skills plugin supports is building Teamwork Graph connectors for Rovo Search and Rovo Chat. The plugin appears in the Claude marketplace as a Forge app builder skill bundle, pairing skills for Atlassian Forge with Forge MCP configuration. Its description states the connector work in these words: "build Teamwork Graph connectors for Rovo Search/Rovo Chat".

Both Rovo products are named, so Lindiwe's request falls within what the plugin covers. She can install Atlassian Forge Skills from its marketplace listing.